Two members of the same Team or Enterprise organization can see Claude open different browsers first. With both browsers enabled, a member who already uses Claude in Chrome continues with it as the default, and a member who doesn't starts in Claude Desktop's built-in browser. Neither default is fixed, since every user can change which one opens first through the **Preferred browser** setting.